An insurance software team generates long policy manuals with Claude on Amazon Bedrock. Their manuals get cut off partway, and they need to know which models can pick up an unfinished answer in a second request.

The feature they want is Resumable Messages, which continues a paused assistant turn by means of a resumption token. On Amazon Bedrock it is in beta on the Messages API, needs the beta header `resumption-2026-10-08`, and covers ten models:

- Claude Fable 5.1 and Claude Fable 5
- Claude Mythos 5.1 and Claude Mythos 5
- Claude Opus 5.5, Claude Opus 5, and Claude Opus 4.8
- Claude Sonnet 5.5 and Claude Sonnet 5
- Claude Haiku 5.5

The team can choose any of these, outside AWS GovCloud, where the feature is unavailable. Amazon Bedrock (bedrock-runtime) is a separate offering with its own model list.